# Specification: chat alerts for plugin administrators

This tool reads the Compliance API Activity Feed of a Claude Enterprise organization and posts a message when something notable happens to a plugin. The feed records writes made through the Plugins API along with several related events.

| Alert | Event to match | Known gap |
| --- | --- | --- |
| Members now get a different version | `claude_plugin_served_version_updated` | The same event covers a rollback and a promotion. |
| Who can use one plugin changed | `plugin_installation_preference_updated` | It fires for setting or removing that plugin's installation setting, and not for marketplace defaults. |
| A marketplace default may have changed | `marketplace_updated` | One event covers every inheriting plugin. A synchronization started in claude.ai also emits it. |
| A content scan finished | `claude_plugin_security_scan_completed` | A scan that ends `errored` is silent. |
| A member's plugin files were downloaded | `claude_plugin_archive_accessed` | The record is not guaranteed. |

**Access alerts need two rules.** An installation setting controls who can use an organization-owned plugin. When a marketplace's default setting changes, the organization-wide value shifts for each plugin that inherits it, yet no per-plugin event appears. A rule that watches only `plugin_installation_preference_updated` misses that change.

**The scan alert must not say "passed."** The event is emitted whenever a scan reaches `status: completed`, whatever its `assessment` is. The message should say that the scan finished.

**Alerts that cannot be built.** Listing plugins, looking one up, and reading version history leave nothing on the feed. The one read through the Plugins API that is recorded is the archive download of a member-owned plugin, so downloads of organization-owned plugins cannot be alerted on, and the lack of an alert does not prove that no download took place.